WideSearch, a broad web-research benchmark, supplied two distinct datasets to Anthropic's Claude Platform cost guide. The effort comparison used 200 problems, while the cost-concentration chart used a separate run of 20 problems at 3 runs each on August 3 to 4, 2026. Costs for that chart came from per-request billing records. It covers 59 of the 60 runs; the remaining one, billed $10.91 USD of the $432.31 USD total, had no cost recorded with its result and was left out.